**Q: I've tried automated reviewers before and they buried me in false alarms. Does Claude Code's Code Review do anything to weed those out, or is it one pass over the diff?**

It takes more than one pass. When Code Review for Claude Code runs on a GitHub pull request, several agents work in parallel on the diff and the code around it, and each agent is assigned a different class of issue. After that, a verification step compares their results against how the code actually behaves, specifically to filter out false positives. Code Review is available on Team and Enterprise plans, though not for organizations that have zero data retention enabled.